**Isn't Opus the top of the Claude range?**

*My agent does long multi-step reasoning and my evals on Claude Opus 5.6 aren't passing, even after I raised the effort. I assumed there was nothing above Opus to move to.*

There is a model above it: Claude Fable 5.2 (`claude-fable-5-2`) is the most capable Claude model. It is meant for demanding reasoning and long-horizon agentic work, and your situation, where evals on Claude Opus 5.6 at higher effort still fall short, is a stated reason to choose it. Claude Fable 5.2 costs $8 per million input tokens (MTok) and $40 per output MTok, twice the $4 and $20 of Claude Opus 5.6. Organizations on zero data retention should check the data retention requirements first.